**I've got a Python list of banned content types and a comment string. What's a clean way to lay them out in a Claude moderation prompt?**

Open with the task, then give each input its own tagged block. The comment goes inside `<message>` tags. Your list of unsafe categories (the kinds of content you don't allow) is joined one per line and placed inside `<categories>` tags:

```python
unsafe_category_str = "\n".join(unsafe_categories)

assessment_prompt = f"""
Determine whether the following message warrants moderation,
based on the unsafe categories outlined below.

Message:
<message>{message}</message>

Unsafe Categories:
<categories>
{unsafe_category_str}
</categories>
"""
```

This prompt is where your application's moderation needs get defined, since Claude judges the message against the categories you list. Anthropic's full example goes on to specify a JSON response format after the categories.